**Seeing the exact path a client sent through srt**

A request filter that needs the client's original spelling cannot rely on `request.url` in the Anthropic Sandbox Runtime (srt), because that parsed URL has its dot segments resolved. With `filterRequest` set, srt forwards the spelled bytes unchanged unless the mode is `"normalize"`, after first removing any `#` fragment in all modes (`%23` counts as data and is kept). An empty query, dots in the query, `;` parameters, `%2F` and `//` past the first segment are not treated as ambiguous. The callback finds the spelling in `requestTarget`, alongside `normalizedRequestTarget` and `requestTargetIsAmbiguous`, in its second argument.